**Q: I noticed the OpenSTAAD MCP Server has a "Verified" label in the Claude marketplace. I take that to mean Anthropic confirmed who the developer is. Have I got that right?**

You have. "Verified" is the developer tier shown on the OpenSTAAD MCP Server listing, and the Claude marketplace explains it this way: "Verified plugins come from developers whose identity Anthropic has verified." For this plugin, which connects Claude to STAAD.Pro through the OpenSTAAD API, the developer is Bentley Systems Inc. The label therefore tells you that Anthropic has verified the identity of Bentley Systems Inc. as the plugin's maker.